**Q: What goes into a bid recommendation in the supplier-quote-request skill? Only price?**

Price is one of six factors. The `supplier-quote-request` skill in Claude for Manufacturing has Claude weigh the price at each quantity break, the first-order total (extended price plus one-time tooling), lead time against the buyer's first article date, exceptions taken to clauses, the supplier's approval status, and single-source exposure.

Two conditions come attached. A supplier marked `not_confirmed_approved` may still be recommended, but only with its requalification named as a condition. And when the comparison is missing a supplier, that gap is stated beside the recommendation.